**Helping a customer with several accounts link the right pair**

Picture a customer who has two accounts in your product and more than one Claude login. To avoid a wrong pairing in Linked billing, a beta feature of Claude Platform OAuth, make both sides visible. Your side is covered by showing the product account next to the button that begins linking. The Claude side is covered by prompting them to confirm the account named on the approval page. Tell them as well that approval requires the Admin or Billing role in their Claude organization.